**`client.beta.files.list` with `scope_id`**

Called with `scope_id` set to a session ID and the beta flag `managed-agents-2026-04-01`, the Python SDK method `client.beta.files.list` returns every file in that Claude Managed Agents session. The result mixes uploaded inputs, such as a user's CSV, with whatever the agent wrote. Each entry has a `downloadable` attribute, and keeping only the entries where it is true leaves the agent-generated outputs, such as reports and charts.

```python
outputs = client.beta.files.list(scope_id=session_id, betas=["managed-agents-2026-04-01"])
for f in outputs.data:
    if not f.downloadable:
        continue
    print(f.filename)
```